**Connectors**, an item in the **+** menu beside a thread's message box at claude.ai/code, shows which connectors a running cloud thread in a Claude project has. Connectors are the MCP servers linked to your claude.ai account. Switching one off in this menu reaches beyond the open thread: it removes the connector from that thread and is also saved as your account default. New threads and claude.ai chats then start without that connector until you turn it on again. Projects are in public beta on Pro, Max, Ultra, Team, and Enterprise.